# How to Follow a Managed Agents Workflow Run in Python

A workflow run in Claude Managed Agents is the background execution of a program that the agent wrote to coordinate many agents. It is a beta feature (header `managed-agents-2026-04-01`) on the Claude API, Claude Platform on AWS, and Claude Models on Google Cloud (Anthropic managed). These steps use the Python SDK with an existing `client` and `session_id`.

1. Open the event stream first, and send the `user.message` inside it.
2. Record each run on `workflow_run.created` and remove it on `workflow_run.status_ended`.
3. Key phase names by run ID and phase ID, and print the raw ID when a lookup misses.
4. Decide at each idle whether to stop.

```python
open_runs = {}
phase_names = {}

with client.beta.sessions.events.stream(session_id) as stream:
    client.beta.sessions.events.send(
        session_id,
        events=[{
            "type": "user.message",
            "content": [{"type": "text", "text": "Review the files in /contracts."}],
        }],
    )
    for event in stream:
        match event.type:
            case "workflow_run.created":
                open_runs[event.workflow_run_id] = event.name
                for phase in event.phases:
                    phase_names[event.workflow_run_id, phase.id] = phase.name
            case "workflow_run.phase_started":
                phase_id = event.workflow_run_phase_id
                print(phase_names.get((event.workflow_run_id, phase_id), phase_id))
            case "workflow_run.status_ended":
                name = open_runs.pop(event.workflow_run_id, event.workflow_run_id)
                print(f"{name}: {event.result.type}")
            case "session.status_idle":
                reason = event.stop_reason.type
                if reason == "end_turn":
                    if not open_runs:
                        break
                elif reason != "requires_action":
                    print(f"Session idle: {reason}")
                    break
            case "session.status_terminated":
                break
```

The loop keeps reading on `requires_action`, and on `end_turn` while `open_runs` has entries. It exits on `end_turn` with nothing open, or when the session terminates. Reasons such as `budget_reached`, `retries_exhausted`, and `refusal` are only printed, so write your own handling for them. Tool calls are not answered here, and an agent with custom tools needs a branch for `agent.custom_tool_use`.

An idle event alone proves nothing about completion. The work is done once all observed runs have ended and a later `end_turn` idle arrives that your own request, such as an interrupt, did not cause.